`meeting.rtms_started` is the webhook event used when building Zoom Realtime Media Streams (RTMS) for Zoom Meetings, according to the zoom-rtms skill in the Zoom plugin for Claude. The skill calls this the standard RTMS setup and says it uses a General App with OAuth. As starting points for Meetings, it suggests either the SDK Quickstart or the Manual WebSocket guide.